`sentry_short_id` is the session metadata key that the Sentry autofix quickstart for Claude Managed Agents uses to avoid duplicate fixes. "already has a session" or "has ended" means the process is already driving a session with that ID, or that session is terminated. To run the issue again, wait, or archive the session in the Console or from the CLI:

```bash
ant beta:sessions archive --session-id ... < /dev/null
```

The log message "(picked back up)" needs no action: after a host restart or lost stream, `drive()` replayed the event log and carried on.